**How to set up the iMessage plugin for Claude Code**

The iMessage plugin, available in the Claude plugin marketplace on claude.com, connects Claude Code to iMessage on a Mac so that conversations with Claude can take place in Messages.app. These steps follow installation.

1. **Grant Full Disk Access.** Open macOS System Settings and give your terminal Full Disk Access.

2. **Run the guided setup.** The plugin's configuration command walks you through setup:

```
/imessage:configure
```

3. **Decide who can message the assistant.** The `/imessage:access` command manages pairing, allowlists and policy. An allowlist is a list of contacts permitted to reach the assistant. To add a contact, follow `allow` with that contact, as in this example phone number:

```
/imessage:access allow +15551234567
```

To set the access mode to allowlist, use the `policy` form:

```
/imessage:access policy allowlist
```

The two commands do different jobs: the first puts a particular contact on the list, while the second chooses the access mode.

4. **Start chatting.** Once the plugin is configured, send yourself an iMessage. That message begins the conversation with Claude in Messages.app.